**Do unified chats show up in our OpenTelemetry data?**

*"We already export OpenTelemetry events from Claude. Now that chats spin up cloud sessions on their own under Chat and Cowork unified, do those send anything, or is it a different event format?"*

They send the same events. In the unified Claude experience on Team plans, a chat moves into a cloud session, an Anthropic-managed environment, when a task needs to run code or work with files. If your organization has set up OpenTelemetry export, that chat's cloud session sends the same events as other cloud sessions.

The condition is that export has been set up. The OpenTelemetry setting is in Organization settings > Data and privacy.